Model support for Linked billing, the Claude API beta feature for customer-paid usage, covers twenty model IDs:

- Fable: `claude-fable-5-2`, `claude-fable-5-1`, `claude-fable-5`
- Mythos: `claude-mythos-5-2`, `claude-mythos-5-1`, `claude-mythos-5`, `claude-mythos-preview`
- Opus: `claude-opus-5-6`, `claude-opus-5-5`, `claude-opus-5`, `claude-opus-4-8`, `claude-opus-4-7`, `claude-opus-4-6`, `claude-opus-4-5-20251101`
- Sonnet: `claude-sonnet-5-6`, `claude-sonnet-5-5`, `claude-sonnet-5`, `claude-sonnet-4-6`
- Haiku: `claude-haiku-5-5`, `claude-haiku-4-5-20251001`

These are the models that the feature supports when a product's customers pay through their own Claude organization.